A controller at a crypto fund wants to see exactly how each swap's values will change before anything in the ledger is touched. The tres-asc845-swap-reprice-skill, part of the TRES Finance plugin for Claude Code, includes a preview step for this. The skill reprices the received (inflow) side of a swap to match the surrendered (outflow) side. Before any change is made, Claude presents the stdout summary from the orchestrator script, the plan JSON, or both, as one row per transaction:

```
TX Identifier | Outflow Total | Inflow Before | Inflow After | Adjustment
--- | --- | --- | --- | ---
0xabc... | $1,234.56 | $1,230.00 | $1,234.56 | +$4.56
0xdef... | $5,678.90 | $5,670.00 | $5,678.90 | +$8.90
```

The controller can check in each row that Inflow After equals Outflow Total and see how large the adjustment is.